In environments where a first join to a Zoom meeting is unstable, a web app can test readiness before calling `ZoomMtg.init()` or `client.join()`. It runs diagnostics on permissions, device and network, then applies a policy with three outcomes: `allow`, `warn` and `block`. Only `allow`, or a `warn` that has been approved, leads on to the Meeting SDK join. The diagnostics come from Zoom Probe SDK, and the partner-built Zoom plugin's `zoom-meeting-sdk-web` skill describes the arrangement as an optional preflight gate.